The results template in the Common Room plugin's contact-actions skill (Anthropic's knowledge-work-plugins repository) gives the runId, destination and number of contacts, then counts of Succeeded, Failed and Pending contacts, then a table of failure reason, contacts and fix. Claude is told to report only failure reasons that the action log shows.

```
## [Action] — Results
**Run:** [runId] · [destination] · [N] contacts
- Succeeded: [N]
- Failed: [N]
- Pending: [N]

| Failure reason | Contacts | Fix |
|---|---|---|
```